`TextBlockParam` is the block type that lets a system prompt take part in prompt caching in the Claude Java SDK. Each block holds text and can be marked with `CacheControlEphemeral`, the SDK's cache control object. A list of such blocks goes to `.systemOfTextBlockParams(...)` on `MessageCreateParams.Builder`. The simpler `.system(String)` overload is unsuitable here, since a bare string can't carry cache control.

```java
import com.anthropic.models.messages.TextBlockParam;
import com.anthropic.models.messages.CacheControlEphemeral;

.systemOfTextBlockParams(List.of(
    TextBlockParam.builder()
        .text(longSystemPrompt)
        .cacheControl(CacheControlEphemeral.builder().build())
        .build()))
```